Priya is automating data entry on a sprawling school enrollment page. She needs a map of its elements that later steps can point at, but the page is so large that a full reading runs past the limit.

The `read_page` browser tool in the Claude Messages API returns a structured accessibility tree of the page, or of the subtree rooted at `ref`. The tree contains element references like [ref_7], which can be used as targets in later actions. Output is capped at 50,000 characters. When that cap is exceeded, the read should be narrowed with `ref` or with a smaller `depth`, the maximum tree depth, which defaults to 15.

If the part Priya cares about was returned earlier as `ref_7`, this input reads only that subtree and to a shallower depth:

```json
{ "ref": "ref_7", "depth": 5 }
```